**Design note: when Claude reasons during a tool loop**

*Context.* Our agent calls tools through the Claude API with thinking turned on. We need to know at which points Claude emits thinking blocks, because we want it to reason about what a tool returned.

*Without interleaving.* The first turn takes the tools configuration and user message and yields thinking, text and a tool use request. After we return the tool results, the reply is text only, with further thinking postponed until the next `user` message.

*With interleaving.* Interleaved thinking allows Claude to think between tool calls, including right after tool results arrive. How we get it depends on the thinking mode:

| Mode | Interleaved thinking |
|---|---|
| Adaptive thinking, where Claude sets its thinking allocation dynamically | Automatic |
| Manual extended thinking | Depends on the model |

*Decision.* Use adaptive thinking for requests that should reason over tool output, since interleaving then needs no extra step. If a request uses manual extended thinking, verify that its specific model supports interleaving before relying on it.

*Consequences for cost and space.* In the opening turn, every input and output component counts toward the context window, and the thinking, the text and the tool use request are each billed as output tokens. Capacity estimates must include the thinking as well as the visible text.

*Consequences for storage.* Thinking blocks are verified by the API through cryptographic signatures that establish their authenticity. Our history store therefore saves each block exactly as received, signature included, and returns the one tied to a tool request unchanged when posting the result.